Five minutes is the wait after editing OAuth metadata documents when a Claude Enterprise MCP tunnel connector already exists without **Tunnel OAuth configuration** on. Claude then rereads the metadata at the following sign-in. The other cases need an Owner: a connector with the setting enabled is removed and recreated with it disabled, which makes members reconnect, and a server lacking a connector gets one with the setting left off. These cases make up the final step of publishing split metadata.